**I plan to iterate on my Claude app's prompt until the eval score improves. Does that change how big the eval should be?**

Yes. Repeated rounds of changing the app and re-scoring it are called hill-climbing, and they add a second sizing constraint. The usual advice for a first eval of a Claude-powered application, fifteen to a hundred inputs, is capped by how many cases a person will really review. For hill-climbing, size the set against the change you hope to detect too, not only against reviewability. A pass rate has a noise floor of roughly `1/sqrt(n·reps)`, where n is the number of cases and reps is the repetitions per case. A set that is comfortable to read can still be too noisy to reveal the improvement you are after.